**Glossary: terms used in Claude Platform's end-customer ZDR check**

**End customer.** A customer of a platform that builds on Claude Platform. Before offering zero data retention (ZDR) to end customers, the platform checks which ones are eligible. Eligibility takes a direct agreement with the platform plus meeting Anthropic's eligibility criteria.

**Approved criteria.** Eligibility criteria that Anthropic has approved in writing for a platform. The platform applies them to every end customer and records the criteria, the date and the result.

**`policy`.** The type to set when marking an end customer who meets the approved criteria.

**Eligibility list.** Anthropic's list for checking eligibility. A platform without approved criteria gets it, and a platform with approved criteria uses it for end customers who didn't meet them.

**End-customer list.** The platform's own roster, holding each company's legal name and primary domain.

**User profile.** Required for each end customer that the platform marks.

**Legacy ZDR.** A prerequisite only for platforms that separate traffic by workspace.

**Credentials.** Also required before the check begins, with the developer role or higher.

**Platform Zero Data Retention terms.** The terms a company must accept before it receives the eligibility list.

**Verification Portal.** Where an admin accepts those terms, under **Programs**. On Claude Platform on AWS, the admin signs in to the Claude Console from AWS with the **Admin** role. On Claude Models on Google Cloud (Anthropic managed), the admin opens the Claude Console from Google Cloud. Both then go to the Grants or Programs page (https://platform.claude.com/settings/grants) and click **Open Verification Portal**.